**Reaching GitHub and Slack without writing wrappers**

For a release-notes bot, Kwame, an engineering manager, wants Claude to read files on disk, look at GitHub and work with Slack. His plan is to spend the week hand-writing a wrapper function for each service in his Claude Agent SDK app.

The Agent SDK offers another route. Instead of building his own tools, his application can connect to external MCP servers, such as filesystem, GitHub or Slack servers, and give Claude access that way.

Writing custom tools still fits a different need. These are functions he defines himself with `@tool` in Python or `tool()` in TypeScript, each with a name, description, input schema and handler, wrapped in an in-process server by `create_sdk_mcp_server` or `createSdkMcpServer`. His team's own versioning rules are domain-specific logic of that sort. For the filesystem, GitHub and Slack, connecting external MCP servers replaces the wrappers he was about to write.